Andre is a QA tester whose browser checks use a tool other than Playwright. When he ran them in a Claude Code cloud session, his tool looked for Chrome under its customary name and couldn't locate a browser.

Cloud sessions have a built-in Chromium, and the Claude Code 2.1.318 changelog added the usual Chrome names to them. Tools other than Playwright can now find the built-in Chromium through `google-chrome` and `CHROME_PATH`. Andre can see what the variable holds in a session:

```bash
echo "$CHROME_PATH"
```

If his tool looks for `google-chrome` or reads `CHROME_PATH`, it can find the built-in Chromium that way.